**An upload or a text document: which delete applies?**

To erase one item from claude.ai through the Compliance API, a Claude Enterprise organization first asks what the item is. A project document, the plain-text kind of project attachment, is removed singly by its ID through Delete project document. A file needs no further sorting, because whether it belongs to a chat or to a project, the endpoint is Delete file. Neither action can be undone, and the Compliance Access Key must have `delete:compliance_user_data`.